**Who could use Cowork plugins when they first came out, and was it a full release?**

When Anthropic announced plugin support in Cowork, the feature was available that same day to all paid Claude users. Its status at that point was a research preview. Plugins are bundles of skills, connectors, slash commands, and sub-agents that tailor Claude to a role, team, and company, and Anthropic invited paid users to start with its open-source collection, customize those plugins, or build something entirely new.